**I'm cleaning up after Claude Desktop SSH sessions on a Mac build machine. Can't I just kill the `server` process and let everything under it die?**

No, end Claude Code first. The `server` process is the helper that Claude Desktop installs on a Linux or macOS remote machine, and if you end it first, a command that Claude Code is running can keep running.

With Desktop quit on the user's computers, log in as that user and list the processes:

```bash
pgrep -fl "$HOME/.claude/remote/"
```

Run `kill` with the PID of each Claude Code process, which shows a path under `ccd-cli/` on macOS or a version such as `2.1.321-3fb3e65` on Linux. Rerun `pgrep` until no Claude Code process remains. Only then run `kill` with the PID of each `server` process.